**The `usage` object and its code execution counter**

`usage` in a Messages API response reports token consumption and also tracks the code execution tool, Claude's sandbox for Bash commands and file operations. The token figures are `input_tokens` and `output_tokens`. Beside them is the `server_tool_use` object, and one level down inside it is `code_execution_requests`.

```json
{
  "usage": {
    "input_tokens": 105,
    "output_tokens": 239,
    "server_tool_use": {
      "code_execution_requests": 1
    }
  }
}
```